**Setting up a `BM25Index` in Python**

`BM25Index` is the store used for BM25 (Best Match 25) lexical search in Claude Academy's course "Building with the Claude API". The Python example chunks the text by section with `chunk_by_section`, adds every chunk to the store with `add_document`, and then queries the store with `search`:

```python
chunks = chunk_by_section(text)

store = BM25Index()
for chunk in chunks:
    store.add_document({"content": chunk})

results = store.search("What happened with INC-2023-Q4-011?", 3)
```

Each document is a dictionary that holds the chunk under the key `"content"`.